A freelance developer on Linux, Alice, stores private key files in a `keys` folder in her home directory and wants commands that Claude Code runs to be unable to read any of the `.pem` ones.

A wildcard in `sandbox.filesystem.denyRead`, the list of paths sandboxed commands can't read, does this. On Linux and WSL2, the read lists (`denyRead`, `allowRead`, and `ask` entries for reads) honor a trailing `/**`, which makes `~/build/**` equivalent to `~/build`. Any other wildcard counts only if it appears after the first directory name in the entry's full path. Alice's entry `~/keys/*.pem` expands to `/home/alice/keys/*.pem`; the first directory name is `home`, and the asterisk comes later, so it works:

```json
{
  "sandbox": {
    "filesystem": {
      "denyRead": ["~/keys/*.pem"]
    }
  }
}
```